A purchasing manager hesitates before letting a podcast-transcript tool charge its Claude usage to her company's account. She asks the tool's developer what prevents a runaway bill and how she would end the arrangement.

The developer was about to build a budget screen, but Linked billing already gave the paying side both controls. In this feature, released in beta on November 17, 2026 with the `user-profiles-billing-2026-10-01` beta header, a customer linked their own Claude organization to pay for an app's Claude usage, and the app set `billing_policy` on each request to choose who paid.

In the Claude Console, the customer could set a spend cap for the app, and could unlink the app. The developer can point her to those two controls, provided that her organization pays Anthropic directly for API usage, which Linked billing requires.